An administrator at a consulting firm wants to let colleagues run coding sessions on company servers. He needs to know whether his organization qualifies and whether the feature is already switched on.

Anthropic's August 6, 2026 announcement set the conditions for Claude Code self-hosted environments, which run Claude Code sessions on an organization's own infrastructure. They are available in public beta to organizations on Claude Team and Enterprise plans. They are off by default, so an eligible organization will not find them active from the start. They are also not available for organizations using ZDR. The administrator has two checks to make: that the firm is on a Team or Enterprise plan, and that it is not using ZDR. If both hold, the firm is eligible, though the feature starts out off.